Adjudicating findings from detectors D4, D19, D20 and D23 in the anthropics/healthcare fraud-detection skill relies on state Medicaid policy text, which is spread across 51 state sites with roughly 7 different architectures. Those locations do not hold still, since restructured sites, rotating doc IDs and monthly releases that change the path all leave saved settings out of date. The skill lists every state in `STATES.md`, and it records each state's `index` URL, `docs[]` list, `fetchVia` and `siteArchitecture` in a config named `state-policy/<st>.json`.